To feed a credential into his garden-planning tool, a developer wrote a small helper that opens a text file, reads the secret and hands it to the Claude SDK. He is about to write a second wrapper that does the same for the CLI.

Neither helper is needed. The Claude SDK and the CLI read the `ANTHROPIC_API_KEY` environment variable automatically, and that is where a Developer API key, the secret that lets code call Claude, belongs. One command sets it for the current shell session:

```bash
export ANTHROPIC_API_KEY="sk-ant-..."
```

With the variable set in that session, both his SDK code and his CLI commands pick up the key without any loading logic of his own. He can move the stored copy out of the text file and into somewhere safe, such as a secrets manager.